`expiresInSeconds` is an upload parameter of the Claude Files API that sets when a file expires. In the Anthropic Java SDK (2.56.0 or later, no beta header) it appears on the `FileUploadParams` builder. Its value is a whole number of seconds between 3,600 (1 hour) and 7,776,000 (90 days), and the count begins at the upload.

```java
FileUploadParams.builder()
    .file(Paths.get("/path/to/doc.pdf"))
    .expiresInSeconds(86400L)
    .build();
```